# Worked example: dispatching a task from agent view after an upgrade

Priya upgrades Claude Code from v2.1.247 to v2.1.251. Her shell authenticates only through a cloud provider gateway: it exports `ANTHROPIC_BEDROCK_BASE_URL` along with its auth-bypass flag. She opens agent view, the research-preview screen for background sessions, which are conversations that keep running with no terminal attached.

```bash
claude agents
```

**Writing the prompt.** In the dispatch input at the bottom, she presses `Shift+Enter` between paragraphs. On her old version that key dispatched the task and attached her to it. Version 2.1.248 changed it to insert a newline, as in the main prompt. Her `?` overlay lists `ctrl+enter to start and open`, so `Ctrl+Enter` dispatches and attaches at once. That shortcut applies only in terminals whose overlay lists it.

**Reaching the gateway.** The session's requests go through. Version 2.1.251 began passing such gateway variables, `ANTHROPIC_VERTEX_BASE_URL` included, to the session's worker process under the conditions that govern `ANTHROPIC_BASE_URL`. Before that release, the endpoint and flag were missing from the session's environment, and every request from a session that was dispatched or backgrounded from such a shell failed.

**Editing.** Her prompt points at files in a linked git worktree, a second checkout of the repository, and the session has not moved into a worktree. Version 2.1.251 allowed Claude and the subagents it spawns to edit those files.

**Diagnosing a pause.** The session later waits on a permission decision because her `PreToolUse` hook printed an invalid answer. Its row gives the hook event and the schema error. Version 2.1.248 added this detail for `PreToolUse` and `PermissionRequest` hooks; older rows displayed just the pending request.